**`defaultModelEffort` in Claude Desktop on 3P**

`defaultModelEffort`, labeled "Default model effort" in the app, is an enum key in the managed configuration of Claude Desktop on 3P (third-party), available since version 2.110.0. It sets the effort level at which the default model starts, replacing Anthropic's recommended level. The accepted values are `low`, `medium`, `high`, `xhigh`, and `max`. The default model is the first entry of the `inferenceModels` list. When that list is not set, the default model is the first one in the model picker.

```json
{"defaultModelEffort": "medium"}
```